**Questions and answers: auditing older Claude model IDs with the `ant` CLI**

*A search of our repository found `claude-opus-5-5`, `claude-sonnet-5-5` and `claude-haiku-4-5-20251001`. What are they?*
Those IDs are Claude Opus 5.5, Claude Sonnet 5.5 and Claude Haiku 4.5, the previous models in the Opus, Sonnet and Haiku families. The newer models in those families are Claude Opus 5.6, Claude Sonnet 5.6 and Claude Haiku 5.5.

*We also call Claude Opus 4.5 and Claude Sonnet 4.5. What is their status?*
On Anthropic-operated platforms, Claude Opus 4.5 is deprecated and Claude Sonnet 4.5 is retired. Every request to a retired model fails. Partner-operated platforms follow retirement schedules of their own.

*Can we swap in the recommended replacements directly?*
Not if the request ends with a prefill, which is an `assistant` message placed last in `messages`. The replacements recommended for Claude Opus 4.5 and Claude Sonnet 4.5 don't accept one.

*How do we try a newer model from the terminal?*
The `ant` CLI sends a Messages API request with `ant messages create`:

```bash
ant messages create \
  --model claude-opus-5-6 \
  --max-tokens 1024 \
  --message '{"role": "user", "content": "Hello, Claude"}'
```

*What about testing a multi-turn conversation?*
Give `--message` once per turn, or write the request as YAML in a heredoc with `model`, `max_tokens` and `messages` keys:

```bash
ant messages create <<'YAML'
model: claude-opus-5-6
max_tokens: 1024
messages:
  - role: user
    content: Hello, Claude
  - role: assistant
    content: Hello!
  - role: user
    content: Can you describe LLMs to me?
YAML
```

The `assistant` entry in this YAML is not a prefill, because a `user` message follows it.